**How far can I trust `access: "read_only"`?**

Question: We share a team glossary as a memory store across Claude Managed Agents sessions on our own hosts. I've been telling people read-only means nobody can alter it anywhere. Am I overselling?

Answer: Somewhat. The store itself is safe: for a store attached with `access: "read_only"`, the worker that syncs memory in a self-hosted sandbox never uploads anything from its directory. The downloaded copy is less protected. The `write` and `edit` tools refuse to change those files, but `bash`, and any custom tool or MCP server you serve from the sandbox, can still modify them locally. Such changes never reach the store, though that session's copy of the glossary can differ from it. The feature is in beta.